Farmers using a crop-advice app text in questions about pests and wait for a reply. The developer behind it calls the Claude API and has been timing those waits by hand, with no name for the number and no idea what moves it.

The number is latency: the time the model takes to process a prompt and generate an output. Several things can influence it. One is the size of the model handling the request. Another is the complexity of the prompt. A third is the underlying infrastructure that supports the model and the point of interaction. These are examples among various factors, so a slow pest diagnosis shouldn't be blamed on a single cause by default. The developer can list the model in use, review what the prompt asks for, and keep infrastructure in mind when comparing timings.